**Q: First time setting up command messaging with the Zoom Video SDK on Linux. What do I need at the top of my header file, and is there an official project I can compare mine to?**

The Linux command channel example in the partner-built Zoom plugin, in Anthropic's knowledge-work-plugins repository, starts `CommandHandler.h` with two SDK headers, the GLib header and two standard library headers, followed by a namespace macro:

```cpp
#include "zoom_video_sdk_api.h"
#include "zoom_video_sdk_interface.h"
#include <glib.h>
#include <string>
#include <functional>

USING_ZOOM_VIDEO_SDK_NAMESPACE
```

GLib matters because the example uses `g_idle_add()` to move SDK calls from background threads onto the GLib main thread. As its official sample, the example names Zoom's videosdk-linux-raw-recording-sample repository on GitHub, at https://github.com/zoom/videosdk-linux-raw-recording-sample.